An event planner words his own to-dos a little differently from the way his team titles them in the shared tracker. He worries that a sync will create duplicates or change his list behind his back.

The `update` skill in Anthropic's productivity plugin sets a rule for each outcome when Claude compares external tasks with `TASKS.md`, the plugin's task file:

- A task found externally but missing from `TASKS.md`: offer to add it.
- A task already in `TASKS.md`, matched by fuzzy title: skip it.
- A task in `TASKS.md` but not in the external source: flag it as potentially stale.
- A task completed externally but still in the Active section: offer to mark it done.

Fuzzy matching on titles handles minor wording differences, which addresses his duplicates. Claude presents the diff, and the planner decides what to add or complete.